**Q: Ruby app here. My only backup model was failing, and instead of an exception I got Claude's refusal back from a non-streaming call. Why no raise?**

A: The Ruby SDK handles failed retries that way. With `Anthropic::BetaRefusalFallbackMiddleware` (client-side refusal fallback, beta), an error on a non-streaming retry causes the next entry in the fallback list to run. If the last entry fails, the caller receives the refusal. With a single-entry list, the first entry is also the last, which explains your result. Check for `stop_reason: "refusal"` on the response rather than relying on a rescue clause.

The state is built and passed like this:

```ruby
state = Anthropic::BetaFallbackState.new
# argument on the call:
# request_options: {fallback_state: state}
```